`ant`, the command-line client that Anthropic ships for the Claude API, reports a failed request in parts. The HTTP method, the URL and the status are written to stderr, the shell's error stream. The error message itself depends on the installed release: `ant` 2.17.0 and later write it to stderr alongside the other three, while releases older than 2.17.0 wrote it to stdout. This failing command shows the split, with the message on stderr only from 2.17.0 onward:

```sh
ant beta:agents retrieve --agent-id bogus --transform-error error.message -r
```